The `compaction` field and the `compact-2026-09-04` beta header together trigger on-demand compaction, the Claude API beta that returns a conversation summary in place of a reply. The field takes one object:

```json
"compaction": {"type": "summarize"}
```

It is added to a request whose `messages` hold the conversation in its current state. The beta header travels with that same request, and with every later request that carries the signed summary block that comes back.